Priya runs a shared Kubernetes cluster, and her security team refuses any manifest that grants `*` verbs. She is installing `cma-dispatcher`, the process that polls a CMA environment's work queue and gives each session its own sandbox pod through Kubernetes Agent Sandbox. She picked `-claim-mode sandbox_claim`, the claim path, on which the dispatcher creates a SandboxClaim object for each session. Her question is which permissions to request on those objects.

The dispatcher's namespaced Role needs six verbs on `sandboxclaims` in the `extensions.agents.x-k8s.io` API group:

| API group | resource | verbs |
|---|---|---|
| `extensions.agents.x-k8s.io` | `sandboxclaims` | create, get, list, watch, delete, patch |

The dispatcher creates claims for sessions, lists them at startup, deletes those whose session is terminated or missing, and patches the `anthropic.com/last-active` annotation. The claim path exists only on API version `v1beta1`. On the direct path (`-claim-mode direct`), the dispatcher needs no SandboxClaim access.